**Q: Claude Tag's BigQuery queries all come back with `Request is prohibited by organization's policy`. What's going on?**

Look for a `vpcServiceControlsUniqueIdentifier` in the error details. That message and that identifier are how Claude Tag's queries fail when the Google Cloud project holding your BigQuery data sits inside a VPC Service Controls perimeter, a boundary that the queries have to be allowed to cross. The fix is to add an ingress rule to the perimeter that admits the service account you created for Claude. Then ask Claude to rerun the failed query. With the rule in place, the perimeter doesn't stop a leaked key for that account, so delete your downloaded key file once the connection works.